`Anthropic.Exceptions` is the namespace for exception types in the Anthropic C# SDK for the Claude API. Among the classes it defines are `AnthropicApiException`, `AnthropicRateLimitException` and `Anthropic5xxException`, and the namespace contains further exception types beyond those three. The following directive lets C# code refer to them by their short names:

```csharp
using Anthropic.Exceptions;
```